The Claude icon in VS Code is an orange starburst that the Claude Code extension places at the top right of the editor. Open any file and click that icon to bring up the chat panel. At the bottom of the panel is the prompt box, where you type a question for Claude and send it by pressing `Enter`.